**`subscriptions/listen` with `toolsListChanged: true`**

`subscriptions/listen` is the request a Model Context Protocol (MCP) client sends, with `toolsListChanged: true`, to follow changes to a server's tools under specification 2026-07-28. The server answers with `notifications/subscriptions/acknowledged`. Later, when its tools change, the server sends `notifications/tools/list_changed`, and the client responds by issuing `tools/list` again to receive the updated tools. This exchange is the optional part of the tool message flow and applies to servers that declared the `listChanged` capability.